**Q: I'm new to Claude Code plugins. How do I try Replay Theater once, and how do I install it if I like it?**

Clone the anthropics/claude-code-playground repository and work from its `claude-code/mods` folder:

```bash
git clone https://github.com/anthropics/claude-code-playground.git
cd claude-code-playground/claude-code/mods
```

Check the plugin, then try it for a single session:

```bash
claude plugin validate ./replay-theater
claude --plugin-dir ./replay-theater
```

To install Replay Theater, add that same folder as a local marketplace and install the mod from it:

```bash
claude plugin marketplace add ./
claude plugin install replay-theater@claude-code-playground-mods --scope user
```

The mod needs Claude Code 2.1.287 or later, where mods load by default. After loading it, ask Claude for a change that edits files so that there is something to replay.